**Cloud provider controls stop applying after a move to Claude Enterprise**

Controls from a cloud provider such as Amazon Bedrock have no effect in Claude Enterprise, so an administrator moving Claude Desktop begins by reviewing which security controls stop applying, along with what data migrates. Preparation of computers and organization settings comes next. The configuration change follows, and it goes to a small number of computers before the rest. Users then receive their own instructions, and the work ends with confirming that every computer has completed its migration. Together these five stages make up the Claude Desktop migration from a cloud provider to Claude Enterprise.